**Prompt length test in the Claude Cookbook's latency guide**

The Claude Cookbook's latency optimization guide, published November 2, 2026, timed one-token replies on the Claude API to prompts that were new and uncached, keeping the fastest of three runs. Prompts grew from about 17,000 tokens to 200,000. Opus 5.5 went from 0.52s to 0.96s, Sonnet 5.5 from 0.44s to 0.94s, and Haiku 5.5 from 0.50s to 1.02s. Each model added about half a second, which works out to roughly a quarter of a second per 100,000 input tokens. Latency changes with service conditions, so these results may not replicate from run to run.